**An authenticated MCP request (protocol version 2026-07-28)**

An authenticated Model Context Protocol (MCP) request over HTTP carries the access token and protocol details in headers, and a JSON-RPC message in the body. Under version 2026-07-28, a `tools/list` call looks like this:

```http
POST /mcp HTTP/1.1
Host: your-server.com
Authorization: Bearer eyJhbGciOiJSUzI1NiIs...
Content-Type: application/json
Accept: application/json, text/event-stream
MCP-Protocol-Version: 2026-07-28
Mcp-Method: tools/list

{
  "jsonrpc": "2.0",
  "id": 1,
  "method": "tools/list",
  "params": {
    "_meta": {
      "io.modelcontextprotocol/protocolVersion": "2026-07-28",
      "io.modelcontextprotocol/clientInfo": {
        "name": "ExampleClient",
        "version": "1.0.0"
      },
      "io.modelcontextprotocol/clientCapabilities": {}
    }
  }
}
```

The `params._meta` object holds the protocol version, the client's name and version, and its capabilities.